# Prompt audit: two sentences about thinking, checked against Claude Sonnet 5.5

A team found these sentences in different system prompts for its Claude API applications.

**Sentence A, in a tool-using agent:**

```text
Do not think before responding.
```

*Verdict: remove it.* This agent ran with thinking off and is moving to Claude Sonnet 5.5. The replacement is a request setting, `thinking: {"type": "between_tools"}`. It is the model's lowest thinking setting and is accepted only at `high` effort or below. Instructions not to think make Claude Sonnet 5.5 more likely to put internal XML tags in its visible output.

**Sentence B, in a shipping-rule checker with no tools that returns JSON through structured outputs:**

```text
Think the problem through before you answer.
```

*Verdict: keep it, place it last in the system prompt, and fix the thinking setting.* The checker was sending `between_tools`. Without tools, that setting means Claude Sonnet 5.5 doesn't think before it answers, so the sentence has no effect and accuracy on multistep tasks is lower. The checker needs adaptive thinking.

Once adaptive thinking is on, the sentence makes the model think first more often. The payoff depends on effort:

| Effort | Accuracy with the sentence | Increase in output tokens |
|---|---|---|
| `low`, `medium` | Higher, but short of what `high` reaches | Larger |
| `high` | Close to `xhigh` | Modest |

The team has one alternative to Sentence B. Running at `xhigh` effort with adaptive thinking gives the highest accuracy on these tasks even when the sentence is absent, and it uses more output tokens than `high`.